**Rerunning Terraform keeps failing because the bucket name belongs to another AWS account**

*I heard that you just repeat the apply when the Enterprise Frontier Safeguards storage setup fails. Three tries, same result.*

Repeating works for a first apply that fails partway, but not for this error. When a different AWS account already owns the bucket name you entered, the Terraform apply for customer-owned storage in Enterprise Frontier Safeguards (EFS, in beta) creates no resources, and more attempts won't change that.

In the Claude Console, delete the storage destination (the bucket's entry under **Storage destinations**). Connect a new one using a different bucket name. Then apply using the commands that the **Connect storage** dialog provides for that new destination, not the ones from before.